**Console button or HTTP call: two routes to the same pause in self-hosted Claude Managed Agents**

An operator of a self-hosted Claude Managed Agents server has two ways to pause an agent. The SDK and the `ant` CLI offer no third way, since neither includes a pause method.

*The console route.* In the console on the server, go to **Agents**, open the agent, compare the ID in the URL with the one you intend to stop, click **Pause agent** and confirm. This route exists only when that console shows risk detection, and only for an agent that is neither archived nor paused already.

*The HTTP route.* Send a `POST` with no body, carrying the API version and the Managed Agents beta header:

```bash
curl "$ANTHROPIC_BASE_URL/v1/agents/agent_local_011CYm1BLqPXpQRk5khsSXrs/pause" \
  -sS \
  --fail-with-body \
  -X POST \
  -H "x-api-key: $ANTHROPIC_API_KEY" \
  -H "anthropic-version: 2026-10-21" \
  -H "anthropic-beta: managed-agents-2026-04-01"
```

Here `x-api-key` holds the server API key, which fits a server without single sign-on (the default) or an operator who can't get a token. Single sign-on settings can refuse that key. An administrator or the agent's creator can replace the header with `Authorization: Bearer $ANTHROPIC_AUTH_TOKEN`, holding their single sign-on token.

*What both routes cost.* A pause ends the sandboxes of all the agent's sessions, even idle ones, plus those of coordinators' sessions in which the agent is running a command. Processes, logs and files stored outside a `/workspace` volume do not return when the agent is unpaused.

*How to tell it finished.* The agent first reports `pausing`. Poll `client.beta.agents.retrieve(agent_id).to_dict().get("status")` with the Python SDK until `status.type` reads `paused`, which usually takes under 30 seconds. An **Idle** label on a session in the console settles nothing, because sessions can carry it while the agent is labeled **Pausing…** or **Paused**.